On a Wednesday, a sales operations manager asks for "last week's" bookings. He could mean the past seven days or the calendar week that ended, and the newest rows may not have arrived yet.

Anthropic's warehouse skill skeleton, from the June 3, 2026 article "How Anthropic enables self-service data analytics with Claude," tells Claude to decide date windows and timezone before querying. It has entries for the convention on as-of date versus trailing-N days, and for the default timezone with an exception for certain reporting rollups. It defines "last week/month" as the last complete calendar week or month, not trailing 7 or 30 days, which settles the manager's request. It also covers freshness lag: some tables settle late, so the instruction is to anchor on `MAX(date)` rather than "yesterday."